**Q: I've written plenty of policies that ended up on a shelf. Does Claude give a nonprofit anything for actually running an AI policy day to day?**

In Claude Academy's "Generate an AI policy" example it does. Alongside the Word policy document, Claude builds an Excel workbook for implementation and tracking. Its tabs cover use case requests (intake and approval workflow), risk assessment (a matrix with scoring rubrics), training tracking (completion against a staff roster), vendor evaluation (a checklist for procuring AI tools), compliance monitoring (with a quarterly review schedule) and a policy exception log.

The workbook is functional as well. It has data validation dropdowns, conditional formatting that highlights risks, working formulas for scoring, frozen headers for navigation, and an executive dashboard that summarizes governance status.